**Why the SDK's retry of a fast mode request returns 400**

A refused fast mode request is picked up by the Claude SDK's refusal fallback middleware, yet the retry ends in a 400 error. One cause: the fallback model has no fast mode, and the retry still asked for `"fast"` because the fallback entry said nothing about speed. Leaving the field out doesn't clear it in client-side fallback. An explicit `null` does, written in TypeScript as:

```typescript
{ model, speed: null }
```

Python spells the same value `None`.